Making sure that nobody lower in the Claude for Government hierarchy re-enables Claude Desktop's self-updating takes a tenant administrator. Organization owners have partial power here: they may block updates for the organization they own, yet locking that choice is beyond their role. An agency that distributes macOS and Windows updates itself therefore asks a tenant administrator to enable and lock **Block automatic updates** on the Config page, and also adds `disableAutoUpdates` with the value `true` to device profiles.